**Decision guide: which prompt to give Claude's ClinicalTrials.gov connector**

Claude's ClinicalTrials.gov connector searches the NIH/NLM clinical trial registry through plain-language prompts. The right prompt depends on whether you need to know about companies, outcome measures or people.

**If you need to see who is active in a disease area and how they measure success,** you are doing competitive intelligence and pipeline analysis. Sponsor discovery and endpoint analysis fit in one request, so there is no need to split them: "What companies are developing drugs for Parkinson's disease? Analyze their trial endpoints". The first sentence asks about sponsors, the organizations that fund trials. The second asks about their endpoints, meaning the outcome measures of those trials.

**If you are choosing endpoints for a protocol of your own,** leave companies out and name the condition and phase instead. "What are the most common primary endpoints used in Phase 3 diabetes trials?" asks for the standard measures in that disease area at that stage of development. The connector's `analyze_endpoints` tool is built for such comparisons, with an aggregate mode that finds common patterns across many trials.

**If you need researchers or sites for a study you are designing,** ask about investigators in the therapeutic area: "Find principal investigators at academic medical centers conducting immunotherapy trials". The connector's `search_investigators` tool returns investigator names, roles, institutional affiliations, facility locations and associated trial information.

| Your question | What the prompt names |
|---|---|
| Who is developing drugs, and what do they measure? | A disease, plus a request for endpoints |
| What is the usual primary endpoint? | A disease and a phase |
| Who runs these trials? | A therapeutic area and a type of institution |